Kenji, the finance lead at a software company, suspects that several long-serving engineers are paid below the market, and the board has asked him about topping up their stock grants. He has a salary spreadsheet and a rough description of the pay ranges. The `/comp-analysis` slash command in Anthropic's HR Plugin, a people operations plugin for Cowork that also works in Claude Code, fits his question:

```
/comp-analysis
```

This command analyzes compensation data and covers benchmarking, band placement and equity refresh modeling, the last of which matches the board's question about grants. Kenji either uploads comp data or describes his bands. In return he gets market comparisons, band placement analysis and recommendations for adjustments. The command works standalone from an uploaded CSV or described bands, and it gains more when a compensation data MCP is connected.